An executive recruiter worries that anything an assistant writes for LinkedIn will read as generic and go out at the wrong hour. He also dislikes decoding charts to learn whether a post worked.

Taplio's marketplace listing for its Claude plugin speaks to each of these concerns. According to Taplio, Claude uses the plugin's tools to do five things:

- research posts that are performing in the user's niche
- write drafts that sound like the user, based on their profile and preferences
- attach the user's images or video
- queue posts for the user's best times
- read analytics back as plain answers instead of another dashboard

Voice is covered by the second item, since the drafts draw on his own profile and preferences. The fourth handles timing and the fifth replaces the charts. Taplio adds that nothing reaches LinkedIn until he grants Claude permission to schedule or publish.